Comparing traces from the same coding agent before and after a model upgrade, a developer may notice a greater readiness to call tools and to go back and verify results. If the upgrade was from Claude Sonnet 4.6 to Claude Sonnet 5 on the Claude API, that pattern is expected. Readier tool use and readier self-verification loops are what it means for Claude Sonnet 5 to be the more agentic of the two by default.